**What validation should my provisioning form run on names before it creates WIF resources in Claude Platform?**

Workload Identity Federation names have three requirements, and they apply to service accounts, federation issuers and federation rules alike:

1. The name matches `^[a-z0-9-]+$`, so it contains only lowercase letters, digits and hyphens.
2. Its length is 1 to 255 characters.
3. No other resource of the same type in your organization uses it.

`gha-deploy` and `inference-worker` pass the pattern, while `inference worker` fails on the space and `deploy:main` fails on the colon. Your form can test the first two locally. The third is scoped per type, so an issuer and a rule may both be called `github-actions`, but two issuers may not.